Claude for Financial Services Skills come as a set of six: comps analysis with public/private peers, Discounted Cash Flow (DCF) modeling, initiating coverage research, strip profile/business overview creation, due diligence data pack creation, and Earnings Analysis. They are not limited to one per workflow. Many financial workflows benefit from using several of these Skills together, and leveraging multiple Skills is a recommended practice. Availability is restricted during the research preview to Claude for Financial Services users who sign up on the waitlist; Enterprise plan customers can contact their account manager for priority access.